The Livestorm plugin in the Claude marketplace lists eight tools that deal with events and sessions, each carrying the `livestorm_` prefix:

```
livestorm_create_event
livestorm_get_event
livestorm_list_events
livestorm_delete_event
livestorm_create_event_session
livestorm_get_session
livestorm_list_event_sessions
livestorm_delete_session
```

The first four names refer to events and the last four to sessions. Both groups follow the same pattern of create, get, list and delete.